**Q: Why did Chronograph pick Claude Enterprise?**

Chronograph, a portfolio monitoring and analytics platform for institutional private equity investors, evaluated alternative platforms before selecting Claude Enterprise. Anthropic's case study says the team identified these key factors:

- Anthropic's commitment to AI safety, which aligned with the strict security requirements of financial services.
- Claude's reliability for mission-critical applications.
- The ability of the Model Context Protocol (MCP) to connect multiple business systems.

The last factor addressed a problem Chronograph already had, since its business data was spread across HubSpot, Notion, Linear and internal databases.